In the Messages API, a `stop_reason` of `model_context_window_exceeded` means that the response filled the model's context window and stopped there. Claude Opus 5.6 can return it because that model accepts a request whenever the input fits the window, even if input plus `max_tokens` goes beyond it. Python code migrating from Claude Opus 4.1 should add a branch for this value:

```python
response = client.messages.create(...)

if response.stop_reason == "model_context_window_exceeded":
    # Handle context window limit appropriately
    pass
```